**Q: Our whole job fits comfortably in one context window, but I figured splitting it across cheap Claude workers under a coordinator must still save money. Am I wrong?**

For that shape of work, yes. An orchestrator architecture, where a frontier Claude model plans and delegates to cheaper workers, pays for a plan, a handoff and a merge. A single model gets all three for free when the work fits in one context window. The same holds when the work is one dependent chain of steps.

In every such case Anthropic measured, the coordinator's model running alone at lower effort came out ahead. Keep that one model and sweep its effort downward against your eval. Orchestration is for many independent pieces, ideally too many for one context window.